**Q: Python example of handling a turn with several Claude browser use calls?**

For the `browser_toolset_20260801` toolset, loop over `response.content` in order and track failure with a flag. The `handler` argument is your function that runs one browser action and returns a string or a list of content blocks.

```python
NOT_EXECUTED = "Not executed: an earlier action in this turn failed."

def process_tool_calls(response, handler):
    results, failed = [], False
    for block in response.content:
        if block.type != "tool_use" or block.toolset_name != "browser":
            continue
        result = {
            "type": "tool_result",
            "tool_use_id": block.id,
            "toolset_name": "browser",
        }
        if failed:
            result["content"] = NOT_EXECUTED
            result["is_error"] = True
        else:
            try:
                result["content"] = handler(block.name, block.input)
            except Exception as err:
                result["content"] = f"Error: {err}"
                result["is_error"] = True
                failed = True
        results.append(result)
    return results
```

After an exception, later blocks are skipped yet still answered. This version assumes only the browser toolset is declared, so route any other tools separately.